**We run self-hosted Claude Managed Agents on Kubernetes in production and Docker Compose in staging. Same backup command for both?**

Only partly. Both begin with `set -o pipefail` and pipe into `age` for encryption, but `pg_dump` runs differently. On Kubernetes, you run it against a connection string:

```bash
set -o pipefail
PGSSLMODE=require pg_dump -d '<connection-string>' -Fc \
 | age -r "$(cat cma-backup.agepub)" -o cma_server-<old-version>.dump.age
```

On Docker Compose, run it through the `postgres` service from the old Compose directory, leaving `$POSTGRES_USER` and `$POSTGRES_DB` exactly as written:

```bash
set -o pipefail
docker compose exec -T postgres sh -c 'pg_dump -U "$POSTGRES_USER" -d "$POSTGRES_DB" -Fc' \
 | age -r "$(cat cma-backup.agepub)" -o cma_server-<old-version>.dump.age
```

In each, `<old-version>` is the old release's number and `cma-backup.agepub` is your public backup key. The output name must be unused, since `age` overwrites files.